Omar's team at a market research firm runs both overnight bulk jobs and daytime requests through Claude, and he wants to see the two costs side by side. The Claude API's Get Cost By Dimension endpoint can separate them by service tier. Its `service_tiers[]` filter accepts `batch`, `flex`, `flex_discount`, `priority`, `priority_on_demand` and `standard`, and `group_by[]=service_tier` breaks cost out per tier.

```http
GET /v1/organizations/analytics/cost?starting_at=2026-09-01T00:00:00Z&service_tiers[]=batch&service_tiers[]=standard&group_by[]=service_tier
anthropic-beta: analytics-usage-cost-2026-08-24
```

Dropping the filter and keeping the grouping shows every tier that has cost in the range. Because the endpoint is in beta, the header is required. Omar needs an Admin API key or an API key with the `read:analytics` scope, and the endpoint is closed to organizations with HIPAA readiness enabled, which get a 400 error.